Felix tracks token use for an agent that delegates code reviews to helper agents. His report has a column for the breakdown of output tokens, and it stays empty for every delegated review. He assumed that his logging code was dropping it.

The SDK version is the thing to check. Version 0.3.228 of the Claude Agent SDK for TypeScript started carrying `usage.output_tokens_details` through in Agent tool results, which have the type `AgentOutput`. Before that version, the field was not carried through to these results.

Felix upgrades to 0.3.228 or later and reads `usage.output_tokens_details` from each `AgentOutput` to fill the column. For overall cost accounting, the field to use on stream-json results is `modelUsage`, which is cumulative and covers all query-pipeline calls.